**Can a custom role member raise their own access in Claude Enterprise?**

Delegating admin duties through custom roles raises the question of whether a member could expand their own permissions. In Claude Enterprise that is possible in just one situation: the member's role allows editing roles and groups, their own role included. Only trusted security and IT administrators should hold that ability. It comes from a custom role with Identity & Access set to Manage.